An industry analyst is drafting a report on open standards for AI agents. His notes still describe the effort to ship workflow instructions over the Model Context Protocol (MCP) as aiming to publish a specification, and he needs to know whether to update that line.

He should update it. The Skills Over MCP Working Group, which defines how agent skills (rich, structured instructions for agent workflows) are discovered, distributed and consumed through MCP, set a specification success criterion: a published Resources-based Skills extension. That criterion was achieved with Final SEP-2640, the Skills Extension proposal merged on September 13, 2026. His report can state that the specification goal is met and that the extension is Resources-based. It should keep this separate from the group's two other criteria, implementation and interoperability.